**Q: A contractor says our repo needs reorganizing and our examples need converting to a standard schema before our Claude app can be evaluated. True?**

No. Mandating a format is a recognized mistake in eval-building. You don't need to adopt an eval framework, restructure the repository, or express inputs in a particular schema. The eval should be fitted to your codebase, not the other way around. What it needs is a set of input examples, a way to run the app against each one, and a way to grade each output. The runner is usually a plain Python script, though a CLI, a pytest suite, or whatever suits your stack works too. Ask the contractor to read how the code is already organized and build within that.